An engineer at a bike-sharing service is replacing the setup-created certificate authority (CA) of a Claude Enterprise MCP tunnel installed with Helm. An Owner has just given her a setup token, and she needs to get it into the cluster, where an older Secret may still exist.

The token goes in the `tunnel-setup` Secret. These commands remove any earlier copy, then prompt for the token silently and pipe it in:

```bash
kubectl -n mcp-tunnel delete secret tunnel-setup --ignore-not-found
(
  printf 'Setup token: '; read -rs TOKEN; echo
  [ -n "$TOKEN" ] && printf %s "$TOKEN" |
    kubectl -n mcp-tunnel create secret generic tunnel-setup \
      --from-file=setup-token=/dev/stdin
)
```

She pastes the token at the prompt, and success looks like `secret/tunnel-setup created`. The commands assume the install is called `mcp-tunnel`. If hers has another install name, she substitutes it for `mcp-tunnel` throughout.